# Timeline: From `./start.sh` to Unattended Runs in the Sentry Triage Quickstart

This is the order of events when setting up the Sentry triage quickstart (`managed-agents/sentry` in Anthropic's claude-quickstarts repository), which runs a Claude Managed Agent on a schedule.

**1. Launch.** `./start.sh` installs or updates the Sentry plugin for Claude Code and opens a guided setup.

**2. Choose the target.** The plugin's MCP connection lists Sentry orgs and projects. It uses Claude Code's own OAuth (sign in with `/mcp`), a credential that Claude Code keeps and does not expose. This is the first of two deliberately separate authorizations.

**3. Run the setup script.**

```bash
./agents/setup.sh --org <slug> --project <slug>
```

The two slugs are not secret, and the script writes them to `sentry-config.json`.

**4. Create the resources.** The script runs `ant apply`, which creates the agent, the environment and the vault and records them in `claude-lock.json`.

**5. Authorize the scheduled agent.** `oauth_setup.py` turns a browser grant into an `mcp_oauth` credential in the vault. This second authorization is the one Anthropic refreshes.

**6. Probe the credential.** Immediately after creation, `oauth_setup.py` runs `mcp-oauth-validate`. The probe is there because consent completes and the credential saves even when the Sentry organization is going to reject the token. It catches that problem when it can.

**7. Deploy.** A deployment bundles the agent, environment, vault and initial user message with a cron schedule. Its sessions start themselves on Anthropic infrastructure, and after `deploy.py` nothing runs on the user's machine.